A translation-update bot for a travel booking site pushes its branches successfully, but no review request ever shows up on GitHub. A teammate opens each one by hand and wonders what is missing, since the agent clearly has access to the code.

In Claude Managed Agents (beta), the `github_repository` session resource, which clones a repo into the container, gives filesystem and git access only. Generating pull requests also requires access to the GitHub MCP server, which supplies the `create_pull_request` tool.

Keep the repository resource and add the server. Declare it in the agent's `mcp_servers` and add an `mcp_toolset` entry to `tools`, as in these TypeScript fields of `client.beta.agents.create()`:

```ts
mcp_servers: [
  { type: 'url', name: 'github', url: 'https://api.githubcopilot.com/mcp/' },
],
tools: [{ type: 'mcp_toolset', mcp_server_name: 'github' }],
```

Then pass `vault_ids` at session creation, naming a vault that holds the GitHub MCP OAuth credential.